Getting the whole weekly usage limit back immediately, ahead of its regular renewal, is possible in Claude through one particular kind of limit reset. Limit resets are offers that restore usage, and eligible plans receive them occasionally in three types. When the offer shown on the account refills the weekly usage limit to full at once, it is a weekly reset.